`risk-classifier` is a worker in the middle tier of Launch Radar, the launch-triage Managed Agent template in anthropics/claude-for-legal. It has no MCP and no network, and it works from the validated list of launches plus the user's calibration file. The tier, which it shares with the orchestrator, has the tools `Read`, `Grep`, `Glob` and `Agent`. Only the orchestrator in that tier has connectors: read-only Linear, Jira, Asana and Drive. The orchestrator holds no Write tool and never parses raw ticket bodies itself.